Deploys and payments are examples of risky steps, and neither appears in Anthropic's Python async tool loop tutorial for the Claude Messages API, whose slow stand-in tool returns a fixed summary. A production loop differs in two ways. If one of its tools takes such a step, the guidance to follow is "Handle async tool output safely". If its tools return real output like test logs, which may hold text the developer doesn't control, the guidance is "Treat tool output as untrusted".